**Scripts for checking a plugin's hooks at the end of development**

To lint hook scripts for best practices, a Claude Code plugin author runs `hook-linter.sh`. To test hooks before deployment, the script is `test-hook.sh`, and to validate the structure of `hooks.json`, it is `validate-hook-schema.sh`. All three utilities belong to the hook-development skill. Anthropic's plugin-dev toolkit assigns them to the last stage of its development workflow, which it names Test & Validate.